Batches of 128 texts are how the Claude Cookbook's retrieval augmented generation (RAG) guide (July 2, 2024) turns documentation chunks into embedding vectors. Each batch is sent to Voyage AI's `voyage-2` model, and the per-batch results are flattened into a single list. Authentication uses an explicit key if one is supplied and otherwise falls back to `VOYAGE_API_KEY`. In the Python code, `self.client` is a `voyageai.Client`, and the loop lives in `VectorDB._embed_and_store`.

```python
def _embed_and_store(self, texts, data):
    batch_size = 128
    result = [
        self.client.embed(texts[i : i + batch_size], model="voyage-2").embeddings
        for i in range(0, len(texts), batch_size)
    ]
    self.embeddings = [embedding for batch in result for embedding in batch]
    self.metadata = data
```